# Design Note: Why the MCP Apps UI Talks JSON-RPC

**Context.** MCP Apps, specified in SEP-1865 (created 2025-11-21, Final status), is an extension to the Model Context Protocol through which servers deliver interactive UIs to hosts. The UI runs in an iframe and needs a two-way channel to the host application. This note covers the design as accepted; the current specification governs wherever the protocol has changed since.

**Decision.** The UI and the host exchange messages in JSON-RPC, the base protocol that MCP already uses, and no new protocol is introduced.

**Reasons.** Existing MCP infrastructure, including type definitions and SDKs, can be reused. JSON-RPC also brings advanced capabilities, among them timeouts and errors. A security benefit comes with the choice: since all communication from the UI to the host passes through JSON-RPC that can be logged, the messages are auditable. SEP-1865 counts this among its mitigations for running UI content from servers that may not be trusted.

**Alternative 1: a custom message protocol.** MCP-UI, the community project that developed the bi-directional communication model, used its own message types, such as tool, intent and prompt. SEP-1865 considered this approach and observed that those message types can be translated into a subset of the JSON-RPC messages it proposes.

**Alternative 2: a global API object.** Under this design the UI would call methods on a global object in order to reach the host. It was rejected for two reasons. The object has to be injected in a way that is specific to each host, and the approach does not work when the iframe's content comes from an external source. The rejection leaves room for convenience wrappers: syntactic sugar may still be added on the server/UI side.